On the switch date for the Access Transparency log (beta, Compliance API), a new key takes over from the ECDSA key. Anthropic starts signing checkpoints, the signed statements that commit to a log's entries, with the new key that day. On the same date it reissues every organization's latest checkpoint under the new key. The reissue is not limited to active logs: a log that has not grown gets one too.